Teams of AI agents that run 24 hours a day, watch the latest information and alert human curators to anything possibly relevant to a child's case were the goal of a rare disease diagnosis project described in Anthropic's customer Q&A on the Garvan Institute. Each agent in the design specialises in one kind of evidence, such as published literature, clinical registries or population databases. Professor Daniel MacArthur said his team was building this multi-agent approach with Anthropic and with researchers and engineers at the Victorian Clinical Genetics Service and the Murdoch Children's Research Institute.